Optiver, a global trading firm, tests new models on the exam it gives its trading interns, among other evals. The exam has 88 questions covering market mechanics, derivatives pricing, and risk and hedging. Optiver gave each model the full exam five times at each effort level, from low to extra-high, and the models worked without tools. Effort level sets how much a model reasons before it answers.